# Code review: a teardown job for a draining EFS bucket

**Context.** The job retires an Amazon S3 bucket used as customer-owned storage for Enterprise Frontier Safeguards (EFS, beta) on Claude Platform. The organization is allowed to delete the destination, because Anthropic's records show it uses Claude for internal tools alone. The bucket's status is `draining`, meaning a workspace used it and none does now. The job empties `slab/` and `media/`, removes Anthropic's IAM roles, and then runs this Python SDK call to the Admin API once:

```python
client = anthropic.Anthropic()

deleted = client.beta.organization.external_storage.delete(
    "estrg_01SDCCSbTxrXDpWc1phhtcfK"
)

print(f"id: {deleted.id}")
```

**1. The prefixes are emptied too early.** Most objects leave by themselves a few days after the retention period ends for the last data sent. Deleting sooner loses data, and Anthropic gives no warning. Wait, and check both prefixes at the top of the bucket and under `safeguards-data/`.

**2. Handle stragglers correctly.** Objects that remain after that point should be deleted without a version ID. The prefixes aren't empty while old versions or delete markers exist, so allow the lifecycle rules at least 3 days after each delete.

**3. The roles go last.** Anthropic looks in the bucket before completing the delete, so its access has to survive until the request succeeds. Remove the roles afterward, and the bucket after that.

**4. One call isn't enough.** For a draining bucket, the first call returns a 400 error with `external_storage_in_use`. Get the External Storage (Anthropic's record of the bucket). If `status.removal_started` is `true`, resend the delete every few minutes until it succeeds. If it's `false`, the error's message says what to do.

**5. Add a confirmation step.** This delete ends Anthropic's use of the bucket and can't be undone.